**My terminal is missing from the macOS Microphone list. Where is the switch?**

*Everyone says to enable my terminal under System Settings → Privacy & Security → Microphone so Claude Code voice dictation can hear me. My terminal isn't in that list at all. Am I looking in the wrong place?*

You have the right screen, but when the terminal app is absent from it, no toggle exists for you to turn on. Reset the terminal's microphone permission state instead, with `tccutil reset Microphone <bundle-id>`, where `<bundle-id>` is your terminal's identifier, such as `com.apple.Terminal`. After you quit the terminal with Cmd+Q and reopen it, the next `/voice` run in Claude Code brings up a fresh macOS permission prompt, which you then allow.